A tooling lead at a logistics company keeps the team's Claude Code plugins in a repository on `gitlab.com`, several subgroups deep. She had been considering a GitHub mirror just so colleagues could install from it.

The mirror is unnecessary on current versions. Claude Code 2.1.232 (August 13, 2026) added GitLab support to plugin marketplaces, the sources that plugins are installed from. Bare `gitlab.com` repository URLs, including ones with nested subgroups, began cloning the same way `github.com` URLs do, so she can give colleagues the plain GitLab URL as the marketplace. The release also changed the hint shown when a clone fails on authentication: it names the actual git host in use. Colleagues can confirm they have 2.1.232 or later with `claude --version`.